# Decision guide: tightening what runs outside Claude Code's Bash sandbox

With Bash sandboxing on, Claude Code limits the folders and hosts that Claude's shell commands can reach. Certain commands can nevertheless run outside the sandbox, where none of its limits apply, such as those listed in `sandbox.excludedCommands`. The questions below point to the control that fits each concern.

**Are you content to review retry requests yourself?** By default, Claude can ask to retry a command outside the sandbox, such as after a failure. The Manual permission mode shows that request as a prompt, whose title in a terminal contains **unsandboxed**. A matching allow rule, auto mode's classifier or `bypassPermissions` mode can approve it with no prompt, so the default does not guarantee that you see each request.

**Do you want retries kept inside the sandbox?** Turn on strict sandbox mode. It can be set in either of two places:

| Where | What to do |
| - | - |
| The `/sandbox` command | Choose **Strict sandbox mode** on the **Overrides** tab |
| `~/.claude/settings.json` | Set `sandbox.allowUnsandboxedCommands` to `false` |

Whichever you use, two kinds of command can still run outside: the ones you excluded and the ones you type after `!`.

**Should Claude Code run at all without a working sandbox?** If the answer is no, set `sandbox.failIfUnavailable` to `true` in `~/.claude/settings.json`. Claude Code then refuses to start when the sandbox fails its startup check. Without that setting, Claude's commands run unsandboxed after such a failure.